**Triage log: four data requests at a Claude Enterprise organization**

Our analytics team integrates with the Claude Enterprise Analytics API. This week's queue was routed as follows.

| Request | Routed to |
| --- | --- |
| Engineering wants commits and pull requests per developer per day | User activity data |
| IT wants seat counts and invites still pending | Activity summaries |
| Enablement wants to compare classic projects with the new projects experience | Project, skill, and connector usage |
| Finance wants a new spending feed | Usage and Cost Analytics API |

*Engineering.* User activity includes each person's daily Claude Code sessions, commits, pull requests, lines of code, and tool actions. The requester had found the Claude Code Analytics API and liked its tool acceptance and estimated cost by model. That API, which also reports daily per-user sessions, lines of code, commits, and pull requests, is for Claude Platform organizations.

*IT.* Activity summaries supply both figures, plus organization-level daily, weekly, and monthly active users.

*Enablement.* The breakdowns cover both project types, and skills and connectors too.

*Finance.* The ticket named `cost_report`. That endpoint, together with `usage_report`, `user_usage_report`, and `user_cost_report` under `/v1/organizations/analytics/`, is legacy though still supported. New work should go to the Usage and Cost Analytics API, and our older feed on `usage_report` can be migrated there. No other Claude Enterprise Analytics API endpoint is legacy.

*Plan check.* Engagement and adoption data comes with every Enterprise plan, so the first three requests are unaffected. The API's cost and usage endpoints, which report per-user and organization-level tokens and cost over time, apply to usage-based plans. On seat-based plans they reflect usage credits only.